`aws-external-anthropic:GetBatchInference` is the IAM action on Claude Platform on AWS that authorizes two routes: the one that returns batch metadata and the one that returns batch results. Because the action covers both, a Deny on it stops a principal from reading either. The following statement removes both reads:

```json
{
  "Effect": "Deny",
  "Action": ["aws-external-anthropic:GetBatchInference"],
  "Resource": "*"
}
```